Suppose an organization owner in Claude Enterprise wants a key that reads spend limits or changes member roles. That owner cannot select such scopes, because organization owners may choose only Compliance API scopes, and only for a key covering the organization they own. The person to ask is the primary owner, the role with access to every scope that an Enterprise Admin API key can hold.